**New to this plugin. What goes at the very top of a report that Claude for Manufacturing produces? Can I add a banner image of our plant?**

Leave the image out. The plugin's artifact style guide has every HTML artifact open the same way, with three things: the plant or site name, the page's job in one line, and when it was generated. It rules out a hero or illustration.

```html
<header class="page-header">
  <div>
    <h1>Data Quality Report</h1>
    <p class="meta">Fairview Plant · Generated Sep 8, 2026 06:12</p>
  </div>
</header>
```

Where the page names areas and shifts, it uses the plant's own vocabulary. Those terms come from the config profile that the `onboarding` skill captures when the plant is set up.